**Two subsidiaries, two clouds, one need for Claude**

One subsidiary of a company runs on Google Cloud and another runs on Azure, and neither wants to change its account or billing. The first can be billed through Google Cloud for a service that Anthropic or Google operates, which is Claude Models on Google Cloud. The second gets Azure-native endpoints with charges through the Azure Marketplace, which is Microsoft Foundry.